Claude Mythos 5.2 shares its computer use rules with Claude Fable 5.2. Computer use is the client-side tool for desktop control, and the three tool types fare as follows on both models:

| Tool type | Outcome |
|---|---|
| `computer_toolset_20260801` (computer toolset) | taken wherever computer use is offered |
| `computer_20251124` | rejected, except on Amazon Bedrock |
| `computer_20250124` | rejected on all platforms |

For Claude Fable 5.2, the platforms that take the toolset include Claude Platform on AWS.